**In my Claude app eval, the new version is always candidate B and the judge must name a winner. Anything to fix?**

Both of those choices, and probably a third. A pairwise judge, meaning a model that reads an input plus two candidate outputs and picks the better one, should start from these defaults:

- **Shuffle positions.** Randomize which candidate is A and which is B on every case, not once per run.
- **Allow non-wins.** Let the judge answer `tie` or `both_bad` instead of forcing a winner.
- **Distrust the candidates.** Write the judge's system prompt so that it treats both outputs as untrusted data, not as instructions to follow.

Check your judge prompt for the third item, since your description doesn't mention it.